**Where a session's name appears in TypeScript Agent SDK metadata**

A title given to a session through `/rename`, `--name`, `renameSession()` or the `sessionTitle` output of a hook can be read back later from the session's metadata. In the TypeScript Agent SDK it appears in the `customTitle` property of `SDKSessionInfo`. Despite the name, a value there does not prove that someone chose it: for a session with no custom title, `customTitle` falls back to the AI-generated title if one exists.

```typescript
import { renameSession, getSessionInfo } from "@anthropic-ai/claude-agent-sdk";

async function rename(sessionId: string) {
  await renameSession(sessionId, "Login refactor");
  const info = await getSessionInfo(sessionId);
  console.log(info?.customTitle);
}
```